**Q: I found a third-party MCP server that just talks to a cloud service, but the only install option launches it on my machine over stdio. That's normal, right?**

Treat it as a warning sign and ask why. With stdio, your Model Context Protocol client spawns the server as a subprocess on your computer, so you are granting code execution to something that has no need for local access. The explanation may be innocent, since shipping a stdio process can simply be the easiest route for the author. It is also precisely the route by which a malicious server, or an overcollecting one (a legitimate server that gathers more files, environment variables or traffic than its job requires), reaches a machine. The mismatch isn't proof of bad intent, but it deserves scrutiny before you install.